**Batch job on Opus is starving my advisor, yet I see no 429s**

*One service calls `claude-opus-5-6` directly. Another uses `claude-sonnet-5` with `claude-opus-5-6` as advisor. Could they be competing, and why no HTTP errors?*

They can compete. For Claude's advisor tool (beta, header `advisor-tool-2026-03-01`), advisor calls draw on the same per-model rate limit bucket as direct calls to that model, so both kinds of `claude-opus-5-6` traffic share one bucket.

How a limit shows up depends on which model hit it. When the advisor is rate-limited, the Messages API request succeeds and the `advisor_tool_result` block carries an error with `error_code: "too_many_requests"`. When the executor (here `claude-sonnet-5`, the model generating the response) is rate-limited, the entire request fails with HTTP 429. Monitor both signals.